**Q: Our second Claude Enterprise MCP tunnel install is named `tunnel-staging`. Do I swap the name only in the namespace flag when replacing its connect token?**

A: Swap it everywhere. An install with another install name uses that name in place of `mcp-tunnel` in each of its steps and commands, and that extends to the commands on linked pages. For example, both the namespace and the instance label change:

```bash
kubectl -n tunnel-staging get pods -l app.kubernetes.io/instance=tunnel-staging,app.kubernetes.io/component=gateway \
  -o jsonpath='{..env[?(@.name=="TUNNEL_TOKEN")].valueFrom.secretKeyRef.name}'
```

Unless a step says otherwise, the defaults are these: Helm commands use `values.yaml` and the name `mcp-tunnel`, and Docker Compose commands run in the install's deployment directory.